**Q: My accountant wants a close packet every month and a 1099 list at year end. Is that one skill in the Claude Small Business plugin, or two?**

Two separate skills cover those jobs. For the monthly close, `month-end-prep` reconciles your books against your payment processors, flags what's off, and writes the close packet for your accountant. For taxes, `tax-season-organizer` either calculates quarterly estimated taxes or builds a year-end 1099 list, formatted for your accountant.

There is also a `/tax-prep` command that runs both in sequence: it makes sure the books are closed and then prepares the quarterly taxes or the 1099 list. The plugin works on Pro, Max, Ultra, Team, and Enterprise plans.